A registered patent agent named Wen drafts and files applications all day and never goes near a lawsuit. Choosing "patents" during setup describes her field, but she doesn't want questions about who approves litigation steps. The cold-start-interview skill in the ip-legal plugin (Anthropic's claude-for-legal repository) accounts for this by telling Claude to capture a sub-focus for each IP area the user picks. The skill's own example is "patents — prosecution and licensing, not litigation".

Recording the sub-focus lets later questions skip irrelevant sub-branches as well as whole areas. A prosecution-only patent practice such as Wen's doesn't need the litigation approval chain. In the same way, a trademark practice that does only brand protection doesn't need the prosecution or docketing questions.